In a Dazzer memory, which a user and their team's AI tools share, a correction is meant to replace the earlier record instead of duplicating it, and each claim has a single live answer. Subjects, in the listing's words, "only gather." A quoted source and its connections travel with each fact. These rules for storing and amending records make up saving-and-correcting, a skill in the Dazzer plugin for Claude.